**If the scheduler tries to start my agent and gets rejected before anything runs, is there any trace of it?**

Yes. Claude Managed Agents (beta) writes a deployment run record, with an ID prefixed `drun_`, for every trigger attempt of a scheduled deployment, whether it succeeded or not. These records let you audit failures independently of the session lifecycle, which matters when no session was created at all.

A successful run carries the `session_id` of the session it created. A failed run carries an `error` object, and its `type` explains why session creation was rejected, for example `environment_archived_error`. In Python, list the records with `client.beta.deployment_runs.list(deployment_id=deployment.id)`.